**Got a result with `user_message_uuid` but no `user_message_uuids`. TypeScript Agent SDK. What do I do?**

Fall back to the single field. `user_message_uuids` lists every message of yours that a turn answered and requires Agent SDK v0.3.259 or later. Claude Code sets it together with `user_message_uuid`, the echoed `uuid` of the answered message, so a first reply or result that has the single field without the list came from an earlier Claude Code version.

```typescript
const ids =
  frame.user_message_uuids ??
  (frame.user_message_uuid ? [frame.user_message_uuid] : []);
```

Here `frame` is a first reply or a result. Note the fallback's limit: when Claude Code merges several messages into one turn, `user_message_uuid` names only the last of them.